A data team's lead is about to create a new package of access for Claude and worries that doing so might immediately open repositories to it. It will not. In Claude Tag such a package is called a Bundle, and Create Bundle in Anthropic's beta API makes an empty one:

```
POST /v1/organizations/claude_tag/bundles
```

The new Bundle grants nothing and is not attached to anything. Its Plugins and GitHub repositories are set through separate endpoints, Update Bundle Plugins and Update Bundle Repositories. There is a ceiling to plan around as well: when the organization already has 400 or more Bundles, the create request returns HTTP status 400.